When participants will be given results from study-specific procedures, for instance imaging or laboratory evaluations, the protocol discusses those results. It also sets out how adverse events (AEs) and serious adverse events (SAEs) that are still ongoing will be followed up. Adherence to the study intervention can be described in place or handled by pointing to Study Intervention Compliance, Section 6.4. All three instructions are found in Section 8.2, Safety and Other Assessments, of the protocol template in the clinical-trial-protocol skill of Anthropic's anthropics/healthcare repository.